The infrastructure lead for a music-licensing marketplace dislikes copying `signing-key.pem` between machines whenever an agent server is set up. He would prefer that the private key that signs agent tokens did not sit in a file.

Self-hosted Claude Managed Agents offers two settings that keep the agent identity private key out of files:

* `key_secret` uses your secret manager. The secret managers that the server supports are AWS Secrets Manager, Google Cloud Secret Manager, HashiCorp Vault and Azure Key Vault.
* `kms_key` uses AWS KMS or Google Cloud KMS.

The basic setup points the `key_file` setting at `/run/cma-server/agent-identity/signing-key.pem`, which is the file-based arrangement he wants to leave. His marketplace already uses Google Cloud KMS, so `kms_key` fits. A team that keeps its secrets in HashiCorp Vault would choose `key_secret`.